It is the last day of the month, and a product manager named Elliot still owes his company a summary of what was delivered. He also has a page of meeting notes full of action items that nobody owns yet, and a long list of entries that all need the same edit.

His team's work lives in Fibery, so the Fibery plugin for Claude, which connects Claude to a Fibery workspace, applies to all three jobs. Under the heading "Put your data to work," the plugin's marketplace listing says Claude can draft release notes from what shipped this month, turn meeting notes into assigned tasks, and update a hundred records at once. It names a fourth job as well: writing a client update from open tasks. Elliot's summary corresponds to the release notes, drawn from what shipped.